**Staff can't find "Log in"**

After her university department turned on add-in sign-in in the Enterprise Admin Console, Ingrid got messages from lecturers who saw no "Log in" option in PowerPoint. They were still running the add-in from a manifest file made earlier for a third-party platform.

Such a manifest can hide "Log in", so it has to be replaced. The Claude for Microsoft 365 add-in is deployed from Microsoft AppSource, either for Excel, PowerPoint, and Word or for Outlook. Outlook also needs Microsoft Graph admin consent. An admin who can't deploy from AppSource uses the manifest file for Excel, PowerPoint, Word, or Outlook instead.

Whichever route Ingrid takes, she replaces any manifest made for a third-party platform.